Leave `agent_identity.jwks_uri` unset on a self-hosted Claude Managed Agents server unless the key set for agent tokens is hosted somewhere other than under the issuer URL. The setting is the key set URL that the issuer's discovery document gives, and its default, `<issuer>/.well-known/jwks.json`, already covers keys hosted under the issuer. When you do set a value, supply it to `export-issuer` as well. Every key change has to be followed by an update of the key set at each URL that serves your keys.